**`PreToolUse` hook for protecting files in Claude Code**

A `PreToolUse` hook runs before a tool call, so it can stop Claude Code's `Edit` and `Write` tools from modifying sensitive files like `.env`, `package-lock.json` or anything in `.git/`. The hook script compares the target path with a list of protected patterns. On a match it writes a message to stderr and exits with code 2; the edit is blocked before it runs and Claude gets the message as feedback. Protection is partial, since Claude can still change those files through shell commands.

```bash
echo "Blocked: $FILE_PATH matches protected pattern '$pattern'" >&2
exit 2
```